**Avoiding repeat lookups in a parts assistant**

Each call to the parts database at an auto repair chain is slow, so a developer plans a lookup cache to stop the shop's assistant from fetching the same vendor twice in one chat.

First check whether the agent keeps its full `messages` history on the Claude API. Tool results from earlier turns stay in that list, and Claude can reuse them without calling the tool again. Anthropic's inventory example, written with the Python SDK for `claude-opus-5-6` with adaptive thinking, illustrates this. The first question, about product MUG-7, makes Claude fetch supplier SUP-2. The follow-up, "How about MUG-9? Can both share one order?", triggers only a lookup of MUG-9, because the SUP-2 result is already in the history.

For the repair chain, this means appending each assistant response and each `tool_result` message to one list, then sending the whole unedited list with every new question.